**Setting up dependencies for an embeddings job: what's the pip package name for Voyage AI, and is there a minimum version?**

The package is `voyageai`, Voyage AI's official Python library. Install it with:

```bash
pip install -U voyageai
```

A minimum applies when your credential is a model API key created in MongoDB Atlas: you need version 0.3.7 or later. If your project pins dependencies, keep the `voyageai` pin at 0.3.7 or above, and check any environment where the package was installed earlier.

After installation, `import voyageai` and build a client with `voyageai.Client()`, which picks up the key from the `VOYAGE_API_KEY` environment variable. This library calls Voyage AI's models, which fill a gap for Claude applications because Anthropic offers no embedding model itself.